**Why a saved approval follows you across a repository**

Approve a Bash command permanently in Claude Code with "Yes, and don't ask again", and a later session launched from a subdirectory or a worktree of the same git repository honors it. That reach comes from where the rule is written: Claude Code resolves worktrees back to the main checkout and saves it at the repository root, in `.claude/settings.local.json`. There are exceptions. On Windows, outside a git repository, and in some other cases, the rule is saved somewhere other than the repository root.